Nadia analyzes large log files with Claude Code. Pointing at one with `@` expands it into her message, so she has taken to typing paths by hand and adding "please open this yourself" each time.

Claude Code v2.1.299 or later can do that step for her. Setting `CLAUDE_CODE_DISABLE_FILE_MENTIONS` to `1` stops Claude Code from expanding `@` mentions of files and directories. Claude instead gets the mentioned paths with a note to read them using its file tools. Nadia can go back to writing `@` mentions and drop her extra sentence.

```bash
export CLAUDE_CODE_DISABLE_FILE_MENTIONS="1"
claude
```

The variable is ignored in project and local settings. To keep it for every session, she adds the `export` line to `~/.bashrc`.